One client of a game-localization studio's platform sent its own application for Anthropic's safeguards program three weeks ago. The studio's developer sees a blank status for that client and wonders whether he forgot to flag them as qualifying.

He has nothing to flag. A customer who applies to Anthropic directly for Enterprise Frontier Safeguards (EFS) has no mark, and their status on Claude Platform, `programs.efs` on the user profile, can be empty until Anthropic approves them.

Only one diagnostic step applies to such a customer: retrieve the individual user profile again without any beta whose name starts with `user-profiles-`, since some of those betas leave out `programs`. The steps of looking for a mark and adding a mark don't apply. If the status is still empty after that second read, he should ask the customer where their application stands.